A supply-chain analytics vendor shows each customer's standing in Anthropic's safeguards program on an internal dashboard. Its Go service prints "declined" whenever the status is empty, and account managers have begun apologizing to customers.

That label misreads the field. A customer's Enterprise Frontier Safeguards (EFS) status on a Claude Platform user profile is `programs.efs`, written `Programs.Efs` in Go and C#. It is `null` if the platform's organization isn't set up for programs or if the customer isn't marked as eligible. Other SDK languages show the empty value as `None` (Python, Rust), `nil` (Ruby) or `Optional.empty()` (Java).

An empty value doesn't say whether Anthropic declined the user profile. For a marked user profile, a decline normally reads `rejected`. The dashboard should show "declined" for `rejected` and something like "no status" for an empty value.